**We already re-read the last 4 hours of Security posture activities on each run. I assumed that covers every late arrival. Does it?**

It doesn't, so add a second, wider pass. Once a day, run the same Compliance API Activity Feed loop with a look-back window of 15 days in place of 4 hours. This daily re-read also catches an activity that becomes queryable up to 14 days after its `created_at`.

Only the start of the window changes in the query:

```text
query = activity_types[]=org_security_control_attestation_updated
      & created_at.gte={now - 15 days}
      & order=asc
      & limit=5000
```

The rest of the loop stays the same: page with `after_id`, stop when `has_more` is false, and store only activities whose `id` you haven't already stored. Keep the frequent 4-hour runs going alongside it.